**`MCP_INSPECTOR_SECRET_STORE` and the MCP Inspector's selection order**

`MCP_INSPECTOR_SECRET_STORE` is the first thing an MCP Inspector process consults when deciding where to keep credentials. Set to `keyring`, `file` or `memory`, it settles the choice and nothing is probed. Otherwise the Inspector probes the OS keychain and uses it if the probe reaches it. Failing that, it takes a fallback store and says so on stderr. Every client follows this order. The choice is made a single time per process: at startup for the web backend, and on first use for the CLI and TUI.